# Which organization webhook fields a customer-managed key encrypts

Organization webhooks, a beta feature of the Claude API, send events about an organization to URLs that it registers under `/v1/organizations/webhooks` in the Admin API. Each registered URL is an endpoint, and Anthropic keeps the endpoint records in the organization's default workspace. This location matters when the default workspace uses a customer-managed encryption key, meaning a key that the organization holds in its own key management service (KMS).

In that case, three values of an endpoint are encrypted with the organization's key: the `name`, the `description`, and the signing secret used to verify deliveries. The remaining fields, `url` among them, are not encrypted with that key.

Encryption happens during particular requests. Creating an endpoint encrypts all three values. Afterward the two groups have separate triggers. Any update to the endpoint encrypts `name` and `description`, and replacing the secret encrypts the signing secret.

Endpoints that predate the key are therefore a special case. Their values remain under Anthropic's key until one of those requests reaches them, and nothing in the endpoint's fields reveals which key currently protects a value. Moving an older endpoint fully under the organization's key takes two requests, an update and a secret replacement.

One encrypted value is enough to make the endpoint depend on the key. An older endpoint that has received only an update is already dependent, even though its signing secret is still under Anthropic's key. From then on, whenever Anthropic can't use the key, deliveries and requests that need it fail, and the requests usually come back with a `500` error.